**Q: I saw BiggerPockets in the Claude marketplace. What is it?**

BiggerPockets is a plugin listed in the Claude marketplace that brings real estate investment analysis into Claude. It does two jobs. The first is underwriting real estate deals, meaning working through a deal's numbers with the same calculators that investors use on BiggerPockets.com. The second is searching BiggerPockets' investing library of forum discussions and blog articles. You connect by signing in with your BiggerPockets account. Content search is available to all members, while the deal calculators require BiggerPockets Pro or an active free Pro trial.